**Finding which tool to run, and with what arguments, on Amazon Bedrock**

To act on a tool request from Claude on Amazon Bedrock, your code needs to know which function is wanted, what arguments to give it, and how to identify the request. The function appears as `name`, matching the tool name in your JSON schema exactly, such as `get_current_datetime`. The arguments appear as the `input` dictionary, for example `date_format` with the value `"%H:%M:%S"`. The unique identifier is `toolUseId`. These three fields make up the `toolUse` part of the assistant message.